`anthropic_beta_vault` is a resource in the Anthropic Terraform provider. It manages a vault, which stores credentials for agents to use during their sessions. The provider is in public beta, and its only official source address is `anthropics/anthropic`. Because it is beta pre-release software, later versions may bring breaking changes that require configuration updates. The same provider manages an Anthropic organization and Claude Managed Agents resources as code.